**Does `kms:Decrypt` on EFS roles let Anthropic call my KMS key directly?**

*I see `kms:Decrypt` granted to several roles in the Enterprise Frontier Safeguards template, and I took that as unrestricted use of the key.*

The grant is conditional. In the CloudFormation template for an Enterprise Frontier Safeguards (EFS) customer-held Amazon S3 bucket, the verify, transcripts and review roles may use `kms:GenerateDataKey` and `kms:Decrypt` on the bucket's key only by way of S3. A `kms:ViaService` condition set to `s3.${AWS::Region}.${AWS::URLSuffix}` enforces that. All three roles contain this statement, where `RetentionKey` is the bucket's KMS key:

```yaml
- Sid: EncryptAndDecryptThroughS3
  Effect: Allow
  Action: ["kms:GenerateDataKey", "kms:Decrypt"]
  Resource: {"Fn::GetAtt": [RetentionKey, Arn]}
  Condition:
    StringEquals:
      kms:ViaService: {"Fn::Sub": "s3.${AWS::Region}.${AWS::URLSuffix}"}
```